**Finding the individual destinations and rules lost with a profile**

Deleting a Claude Code agent proxy profile (an access-policy bundle that administrators bind to parts of an organization) produces more than one entry in the Claude Compliance API activity feed, `GET /v1/compliance/activities`. Besides the profile's own deletion record, a separate activity appears per deleted destination and per deleted rule, up to 100 of each for a single profile deletion. The destination entries have the type `ccr_agent_proxy_destination_deleted`, the rule entries have the type `ccr_agent_proxy_rule_deleted`, and both are marked as part of the profile's removal by having `deleted_with_profile` set.